Lucy's design-asset MCP server rejects tokens unless they carry the exact address string a user entered. Some users add a trailing slash when setting up the Claude connector and hit "Authorization with the MCP server failed." She is tempted to remove the check.

The check has to stay: the MCP authorization spec requires a server to verify that each access token was issued for it. The comparison is what should change. Claude sends a `resource` parameter set to the canonical MCP server URL, including any path, with a lowercase scheme and host and no trailing slash, fragment, or default port. Her authorization server should issue tokens with that audience, and her MCP server should accept the canonical value when checking `aud`, instead of comparing byte-for-byte against what the user typed.

Another audience-binding mechanism that her token format supports is acceptable if it confirms the token was minted for her server and not another service.